`max_iterations_reached` ends grading for an outcome in Claude Managed Agents (beta), but it does not necessarily end the agent's work. An outcome is a rubric-scored task whose loop is capped by `max_iterations` (default 3, maximum 20). Once a `span.outcome_evaluation_end` event reports this result, the grader runs no further cycles. The agent may still make one final revision, and the session becomes `idle` after that. The final revision is possible rather than guaranteed.